To fix an outdated expected answer, the maintainer of a Claude API eval has to know which case is affected and why. The comment "some labels may be stale" supplies neither piece. The comment "Case 14's expected answer looks stale - the library changed its default in v3" supplies both, a case to open and a cause to check. Naming those two things is the specificity that makes an eval audit finding actionable.